An insurance intake tool turns free-text claim descriptions into records with fixed fields, using structured outputs on the Claude API. After turning on automatic retries for declined requests, the developer deleted the branch that handled refusals and now feeds every response straight into the record parser.

That branch belongs back in the code. The retry feature is server-side fallback, a beta on the Messages API enabled with the `fallbacks` field and the `server-side-fallback-2026-07-01` header. It normally runs a refused request again on another model. With structured outputs or strict tool use, though, the app can receive a refusal with no further fallback attempt.

Before parsing, the tool should check whether `stop_reason` is `refusal`. A `fallback_message` entry in `usage.iterations` shows whether a fallback model ran at all. The specific cases appear under "Structured outputs and strict tool use" in Anthropic's reference on server-side fallback responses.